**I have an invoice with line items. Attribute or docblock: which one makes the Claude PHP SDK describe each line in the structured outputs schema?**

Either works. The SDK adds an `items` schema (the part of JSON Schema that describes an array's elements) when two conditions hold. The element class must implement `StructuredOutputModel`, and the array property must declare that class, through the `itemClass` argument of `#[Constrained]` or through a `@var` docblock.

```php
use Anthropic\Lib\Attributes\Constrained;
use Anthropic\Lib\Concerns\StructuredOutputModelTrait;
use Anthropic\Lib\Contracts\StructuredOutputModel;

class LineItem implements StructuredOutputModel
{
    use StructuredOutputModelTrait;

    public string $sku;
    public int $quantity;
}

class Invoice implements StructuredOutputModel
{
    use StructuredOutputModelTrait;

    #[Constrained(itemClass: LineItem::class)]
    public array $lines;

    /** @var LineItem[] */
    public array $returnedLines;
}
```

Here `$lines` and `$returnedLines` both get an `items` schema. Scalar element types don't qualify: `string[]` and `int[]` produce only `{"type":"array"}`.